**Q: Lawve AI is just for law firms, isn't it?**

It's aimed more broadly than that. The Claude marketplace listing for the Lawve AI plugin addresses three audiences: people at law firms, people working in-house and people building legal tech. Its wording is "Bring expert guidance into your workflow — whether you're at a law firm, in-house, or building legal tech." That guidance takes the form of skills, which are practitioner-authored instructions for specific legal workflows such as contract review, legal drafting and jurisdiction-specific research. Users in any of the three groups search the catalog of skills from inside Claude.